Three tool names beginning with `search_` (`search_metrics`, `search_by_category` and `search_categories`) close a list of 24 tools in one Claude marketplace plugin. Two others also contain an underscore: `market_data` and `fixed_income`. The remaining 19 are single words: `breadth`, `discovery`, `efficiency`, `environment`, `government`, `jobs`, `liquidity`, `macroeconomics`, `models`, `momentum`, `options`, `overlap`, `performance`, `profitability`, `rates`, `risk`, `solvency`, `valuation` and `volatility`. All 24 tools belong to the Finance Toolkit plugin.